**`Needs a browser sign-in on <host>.`**

`Needs a browser sign-in on <host>.` is a status line that an MCP server can show in the **MCP servers** dialog during a Claude Desktop SSH session, where `<host>` is your host's name. The dialog opens with `/mcp` in the prompt box. Resolving this status involves both machines: obtain the server's sign-in link from a terminal on the remote machine, then open the link in a browser on your own computer.